Henrik's C# program for a sailing club already connects to a server of tide-table tools, but nothing in it talks to a language model yet. He wants Claude in the middle without writing request code by hand.

The C# Model Context Protocol (MCP) client tutorial, for .NET 10.0 or higher, uses Microsoft.Extensions.AI for its chat client. With the `Anthropic` and `Microsoft.Extensions.AI` packages installed, one expression builds it:

```csharp
using var anthropicClient = new AnthropicClient(new() { ApiKey = builder.Configuration["ANTHROPIC_API_KEY"] })
    .AsIChatClient("claude-haiku-5-5")
    .AsBuilder()
    .UseFunctionInvocation()
    .Build();
```

`builder` comes from `Host.CreateApplicationBuilder(args)`, with environment variables and user secrets added to its configuration so that the API key can be read. `AsIChatClient("claude-haiku-5-5")` names the model and produces an `IChatClient`, the Microsoft.Extensions.AI chat client. `UseFunctionInvocation()` turns on automatic tool invocation, so tools on Henrik's MCP server are called when Claude asks for them.